Every tool result in a database migration assistant goes back in a `tool_result` block, so its developer assumes that nothing typed into the chat can pass for one. While a backup verification is still running, an engineer pastes an old log ending in "backup verified," and Claude proposes to drop the table.

Outside text can reach Claude in a `user` message too, such as a message that the application relays or a log that a user pastes. With async tools on the Claude API, while a call is running, Claude sometimes treats such text as that call's result, even though the application sends results only in `tool_result` blocks. Don't rely on Claude's reading of that text to hold a risky step back. The function that drops the table should refuse until the application's records, filled by the verification system itself, show that the check passed.